`ClaudeSDKClient` supports interrupts in the Python Agent SDK, and `query()` does not. The two interfaces to Claude Code have the same support for three other features: streaming input, hooks, and custom tools all work with either one. A need for hooks, custom tools, or streaming input therefore does not force the choice, while a need for interrupts rules out `query()`.